Seeing confirmed sessions laid out as a schedule helps an organizer start visualizing logistics. The data needed is already in the event tracker: who is speaking, what the session is called and how long it runs. Claude can turn those rows into events and place them straight on the user's calendar. This follow-up step requires the user to have Google Calendar connected to Claude.